**Fetching widget data without going through Claude**

Paginating a list, looking up details and refreshing data are fetches that call for no reasoning from Claude. An MCP app widget, an interactive UI shown inline in chat, can make them by going straight to a tool on its own MCP server and awaiting the tool result. The call takes the tool's `name` and its `arguments`. In `@modelcontextprotocol/ext-apps`, as described by the messaging reference in Anthropic's `build-mcp-app` skill, the method that does this is `app.callServerTool`.

```js
const result = await app.callServerTool({ name: "fetch_order_details", arguments: { orderId: "1234" } });
```